Disabling or revoking an organization's own encryption key, or losing the ability to reach it, has a narrow effect on Claude Enterprise sessions from users' machines. The sessions can still be listed and their metadata retrieved through the Compliance API. Transcript pages encrypted under that key, however, come back from the messages endpoint as 503 Service Unavailable, and the messages involved are never reported as `not_captured`. With a usable key, the transcripts are returned normally. This is the behavior of local sessions under customer-managed encryption keys.